**Rules and their exceptions: thinking on Claude Platform**

Thinking is the reasoning Claude does before it writes an answer. Most of its rules carry an exception, so each one below appears together with the condition that limits it.

**Rule 1: every model has it.** Thinking is listed for all Claude models on each supported platform. *Limit:* models are not identical in how they are configured. The default setting, and the values that the `thinking` field accepts, change from one model to the next.

**Rule 2: the Messages API needs no opt-in.** A request that omits the `thinking` field gets thinking by default. *Exception:* where thinking is off by default, the request has to set `thinking` to switch it on.

**Rule 3: the Messages API has an off switch.** It is written `thinking: {"type": "disabled"}`. *Exception:* it applies only to models that accept the `disabled` value, and just a few models let you turn thinking off.

**Rule 4: thinking is HIPAA eligible.** The eligibility covers `/v1/messages` requests with `thinking`. *Exception:* thinking titles, the short status lines that can be shown while Claude thinks, are not HIPAA eligible and have to be left out.

**Rule 5: thinking is eligible for zero data retention.** The applicable endpoint is again `/v1/messages` with `thinking`. *Limit:* restrictions apply to Covered Models, so confirm whether the chosen model is one of them.

Rules 2 and 3 both depend on Rule 1's limit. Before changing the model in a request, look up the new model's default and its accepted `thinking` values in the thinking configuration reference.